`read:org_audit` is a scope that an Enterprise Admin API key on Claude Platform can hold, and unlike most scopes it isn't tied to a single API. A key holding it can call every read endpoint of Admin API user management and every read endpoint of the Compliance API. It can also call every `GET` endpoint of the Plugins API, every `GET` endpoint of the Connectors API (in beta), and the read endpoint for the IP allowlist (in beta).